Anry, the Claude marketplace plugin by Flowganise Pty Ltd, lists two items under "What's included." The first is a connector that shares the plugin's name, Anry, and connects to `mcp.anry.io`. The second is a component named `anry-bootstrap`, which the listing says to use for questions on topics such as a site's revenue, conversions and paid ads performance.